**Is `budget=None` the same as leaving `budget` out?**

*In most Python APIs I've used, passing None for an optional argument means "ignore this." My wrapper around Claude Managed Agents `sessions.update` always forwards `budget=None` when the caller has nothing to change. That's harmless, right?*

No, that wrapper will delete your spend caps. In the Anthropic Python SDK, these are two different requests to `client.beta.sessions.update`. Omitting `budget` preserves the current cap, which is the limit on the session's list cost. Passing `None` is an explicit removal:

```python
# Removes the cap
client.beta.sessions.update(
    session.id, budget=None, betas=["managed-agents-2026-04-01"]
)
```

The mistake can't be undone, since a session without a budget cannot gain one later. Change the wrapper so it leaves the `budget` argument out entirely unless the caller is setting a new cap or deliberately removing it. Budgets are in beta and need `anthropic>=0.121.0`.